**An `ant` command is misbehaving and I want to see the actual HTTP traffic. How, and what ends up in that output?**

Add `--debug`. The Anthropic CLI (`ant`) then prints HTTP requests and responses to stderr:

```sh
ant models list --format json --debug
```

Redaction is narrow. It covers only a fixed list of request headers: `Authorization`, `X-Api-Key`, `Cookie` and a few others. These parts print in full:

- request and response bodies, including prompts, uploaded files and vault secrets
- response headers
- other request headers, such as a token set in `ANTHROPIC_CUSTOM_HEADERS`

Read through the output before sharing it with anyone, since a masked API key does not mean the rest is free of secrets.